# Review Questions: Three Claude for Financial Services Skills

These questions concern three of the Claude for Financial Services Skills, which are in research preview for Claude for Financial Services users admitted through the waitlist.

**Which Skill turns a data room into a spreadsheet?**
Due diligence data pack creation. It organizes material from CIMs (confidential information memorandums) and offering memorandums into Excel data packs covering financials, customer lists and contract terms.

**What does that Skill hand back, and from where does it draw?**
It produces a standardized pack of historical and projected financials, an executive summary highlighting key investment metrics, and normalized data for comps analysis and modeling. Diligence documents in SharePoint or Egnyte are its suggested source.

**Which Skill suits a pitch book or buyer list?**
Strip profile/business overview creation, which condenses a company into 1-2 pages. Its outputs are a company profile presentation with an executive summary, a business overview document showing key metrics and positioning, and an investment thesis summary of growth drivers and risks.

**What data is suggested for profiling a private company?**
PitchBook, for fundamentals and developments. Public company fundamentals come from FactSet, CapIQ or Daloopa.

**Which Skill offers scenario toggles?**
Discounted Cash Flow (DCF) modeling, alongside WACC (weighted average cost of capital) calculations and sensitivity tables.

**What accompanies the Excel DCF model?**
The model holds the cash flow projections and valuation. With it come a sensitivity analysis showing the impact of key assumptions and an executive summary stating the valuation range and key drivers.

**Where should consensus estimates for a DCF come from?**
FactSet is the suggested provider. The other suggested inputs are broker research and public fundamentals from FactSet/CapIQ/Daloopa.